**Doesn't a system message that disappears wreck my prompt cache? The prompt changes when it stops rendering.**

The loss is small. A turn-scoped system message (`clear_at: "next_user_message"`, beta header `mid-conversation-system-clear-at-2026-08-21` on the Claude Messages API) is cleared, meaning its text stops reaching the model, on the request that adds the next user message. On that request, a cache breakpoint still matches if it sits on the turn that came just before the system message, or at any earlier point.

Take this order: user turn A with a breakpoint, the reminder, assistant turn B, new user turn C. With the breakpoint on A, the cache matches there, and the only thing reprocessed is B, the single assistant turn between the cleared reminder and C.